# Decision Guide: What to Ask the CircleCI Connector Around a Release

The CircleCI connector on the Claude marketplace lets a user work with CI/CD (continuous integration and delivery) pipelines by talking to Claude. The situations below match release-time needs to what the marketplace listing says the connector can do and to the tool names it publishes.

**You want to know where a project stands.** Ask Claude for the project's latest pipeline status. The answer arrives in the conversation.

**You need to see which versions are out.** Checking component versions across a fleet is one of the listed day-to-day management tasks. The deployment tools named for components are `list_deploy_components`, `get_deploy_component` and `list_deploy_component_versions`.

**You are asking about environments or deployments.** The deployment group also contains `list_deploy_environments`, `get_deploy_environment` and `list_deployments`.

**A release has to be undone.** You can ask Claude to roll back a deployment without leaving the conversation. The seventh deployment tool is `rollback_deploy_component`.

**The pipeline configuration looks wrong.** The connector's server can serve as a config helper. It assists with validating and troubleshooting your `.circleci/config.yml` setup, and `validate_config` appears among its tools.

**The question is about spending.** Ask Claude to pull usage data, which the connector supports for cost and consumption analysis.